On his first morning, a contract developer named Piotr leaves the model picker in Claude Code on Default and gets a 400 error. His group is permitted only Claude Haiku 4.5, and Default points at a built-in choice outside that list.

His administrator fixes this in the Claude apps gateway, where managed policies under `managed.policies` in `gateway.yaml` deliver settings by identity-provider group. Setting `enforceAvailableModels: true` constrains the Default picker option to each policy's `availableModels` instead of the built-in default, so no role gets a 400 on Default.

```yaml
managed:
  policies:
    - match: { groups: [contractors] }
      cli:
        availableModels: [claude-haiku-4-5]
    - match: {}
      cli:
        availableModels: [claude-opus-4-8, claude-sonnet-4-6, claude-haiku-4-5]
        enforceAvailableModels: true
```

The key is written once, in the catch-all `match: {}` policy. The `contractors` policy inherits it, so Piotr's Default stays within his own group's list, `claude-haiku-4-5`.